Claude Tag, Claude working in a team channel, can be limited to diagnosing a reported bug. The user decides how far Claude goes. When the request asks for the cause only, Claude posts its findings in the thread. It changes no code and opens no pull request in that case.